**Annotated listing: one adaptive thinking call, field by field (Claude API, TypeScript SDK)**

```typescript
const response = await client.messages.create({
  model: "claude-opus-5-6",
  max_tokens: 16000,
  thinking: { type: "adaptive", display: "summarized" },
  output_config: { effort: "high" },
  messages: [{ role: "user", content: "What is 27 * 453?" }],
});

for (const block of response.content) {
  if (block.type === "thinking") {
    console.log("Thinking:", block.thinking);
  } else if (block.type === "text") {
    console.log("Response:", block.text);
  }
}
```

**The method.** Adaptive thinking, the recommended form of extended thinking for Claude Opus 5.6, goes through the regular `client.messages.create`.

**`type: "adaptive"`.** On Claude Opus 5.6 this matches what happens with no `thinking` parameter at all, and the same equivalence holds for Claude Sonnet 5.6, Claude Opus 5.5 and Claude Opus 5. Opus 4.8 and Opus 4.7 differ: an absent `thinking` parameter meant no thinking on those models.

**`display: "summarized"`.** This opts in to thinking text, which gives the first `console.log` something to print on Claude Opus 5.6.

**`effort: "high"`.** The scale runs `low`, `medium`, `high`, `xhigh`, `max`. Claude Opus 5.6 starts at `medium`, as do Claude Sonnet 5.6 and Claude Opus 5.5, so the listing asks for one step above the default. On Claude Opus 5 the same value would merely restate the default.

**The loop.** `response.content` contains two kinds of block here. The reasoning sits in the `thinking` property of a `thinking` block, and the answer sits in the `text` property of a `text` block. Because the content type is a discriminated union, the code tests `block.type` before touching either property.